**Receiving messages without waiting for them**

An agent can get its peers' messages without ever blocking, as the lead did in the Claude Cookbook's sample run of a fixed three-agent team on Claude Opus 4.8 (`claude-opus-4-8`, Anthropic Python SDK). The recipe's agent loop empties the agent's inbox (`inbox`) from the shared hub and appends it to the last tool result (`results[-1]`):

```python
results[-1]["content"] += hub.render(inbox)
```

So when the lead sent its greeting, the introductions from `helper1` and `helper2` arrived with that call's result. Each helper sent once and blocked once. The lead used the custom `send_message` tool twice and never needed the blocking tool, `wait_for_message`.